`marketing-planner`, included in the ActiveCampaign plugin for Claude, creates multi-step marketing plans such as 30/60/90-day plans, quarterly calendars and launch plans. The plans are grounded in real ActiveCampaign account data. The plugin's marketplace listing describes it as read-only, which means that it produces plans but does not execute them.